In the Anthropic Go SDK (anthropic-sdk-go), `client.Beta.Files` and `client.Beta.Skills` are the beta services for Files and Skills. Version 1.68.0 (2026-08-27) changed them in two ways. They stopped sending the dated `files-api-2025-04-14` and `skills-2025-10-02` headers, and they began returning the same shapes as `client.Files` and `client.Skills`, with `Beta` prefixed to the type names. The change did not extend to raw HTTP: requests that still send those headers directly keep receiving the beta shapes.